A screenwriting tool for macOS 27 is moving its dialogue helper from a server into the app. Its developer has a spreadsheet of every request option that the server sets and wants a rule for predicting which rows will survive the move to Swift.

With Claude for Foundation Models, the beta Swift package that conforms Claude to Apple's `LanguageModel` protocol, the rule comes from Apple's side. The package exposes a Messages API capability only when the Foundation Models provider protocol can express it. Whatever the protocol has no representation for is left out.

Streaming, guided generation and tool calling pass that test, and they work through `LanguageModelSession` as they do for Apple's on-device model. Stop sequences, token counting and batch processing fail it. The package is not a general-purpose Messages API client; for direct access to the Messages API in another language, Anthropic offers the Client SDKs.